**What an empty `thinking_delta` is good for**

An empty `thinking_delta` event has no text, yet it matters to clients that stream from Claude Opus 5.6 (`claude-opus-5-6`) or Claude Sonnet 5.6 (`claude-sonnet-5-6`) through the Claude Messages API. These two models send no thinking summary while they think; a `thinking` block's summary, if there is one, follows the end of its thinking. During that wait, the client should treat each empty `thinking_delta` as progress, which keeps it from timing out.